**The `classic.` prefix in Claude Code mods**

`classic.` is the prefix a Claude Code mod adds to the name of a settings hook event, the kind of event that hooks in settings files respond to, in order to handle it. `Stop` becomes `classic.Stop`. On a Team or Enterprise login or a managed machine, the built-in guard skips `classic.` hooks by default in a mod you install.

```javascript
on('classic.Stop', async ($, e, next) => {
  return next(e)
})
```